**Q: Coordinator here. Can Claude find trials based on who qualifies, like a lab cutoff or a mutation, rather than only the disease name?**

Yes, through `search_by_eligibility`, one of the tools in the ClinicalTrials.gov connector for Claude. It lets clinical research coordinators screen for trials that match demographic and clinical criteria such as age and sex.

It also supports keyword searches in the text of a trial's inclusion and exclusion criteria. Example keywords are "BRCA mutation", "HbA1c > 8%" and "ECOG 0-1". With the connector added, you could ask:

```
What breast cancer trials are accepting BRCA-positive candidates at academic medical centers in California?
```